Picture a dependency-update agent that runs under a second agent on a self-hosted Claude Managed Agents server. The operator pauses the dependency-update agent only. The second agent's `/workspace` files aren't protected by that pause, because the second agent was never paused itself. The pause also ends the sandbox of any of that second agent's sessions where the paused agent is running a command. The second agent is called a coordinator, and it has to be paused separately.